**I pasted `https://auth.abc123.tunnel.anthropic.com` into my browser to test a new MCP tunnel route in Claude Enterprise, and it won't load. Did I build the URL wrong?**

The URL may be correct, because a browser can never load that kind of address. It is a tunnel hostname, and tunnel hostnames accept connections only from Claude.

To check the URL, look at its two parts. The first is the route's name, which is `auth` here. The second is the tunnel domain, shown on the tunnel's page in claude.ai, which is `abc123.tunnel.anthropic.com` in this example. Join them and put `https://` in front. Leave the port out, even if the route's internal target has one, as `https://sso.example.corp:8443` does.